**Optional fields of `BetaToolComputerUse20251124`**

The `computer_20251124` computer use tool definition in the Claude API's beta Messages API accepts six optional fields besides `enable_zoom`. They are `allowed_callers`, `cache_control`, `defer_loading` (a boolean), `display_number` (a number or null), `input_examples` (an array of maps) and `strict` (a boolean). Any of them can be left out. This definition uses three of them, with example values:

```json
{
  "type": "computer_20251124",
  "name": "computer",
  "display_height_px": 768,
  "display_width_px": 1024,
  "display_number": 1,
  "defer_loading": false,
  "strict": true
}
```